David Loker, VP of AI at CodeRabbit, located the cause of off-target AI-generated code upstream of the model. In Anthropic's May 27, 2026 article on the company, he explained that developers internalize knowledge as they gain experience and then assume a coding agent shares it. "We're not even aware that we're assuming those things," he said. Requirements that feel obvious go unwritten, and the agent fills the gaps with whatever it considers plausible. That guess often diverges from what the developer intended.